Ahead of a quarterly planning meeting, the co-founder of a specialty coffee subscription business wants to skim recent events in the company's claude.ai organization inside a spreadsheet. The developer she asks starts searching API endpoints for a download option.

The feature that fits lives in claude.ai itself. The audit log export sits on the Data and privacy page under **Organization settings**, at https://claude.ai/admin-settings/data-privacy-controls. Owners and primary owners can use it to download a CSV of organization events, so someone holding one of those roles must run it.

It is a separate feature from the Compliance API. It is also narrower: the lookback window is capped, CSV download is the only output, and chat, file, and project content is not accessible. A one-time skim fits within those limits. For ongoing programmatic use, the Compliance API is the one to standardize on.